**Q: I'm new to running payroll. Apart from overtime, what odd hour patterns will the payroll-prep skill in Anthropic's Small Business plugin point out to me, and what do they usually mean?**

Three of its hours checks come with a note on the likely cause or on why they matter. Zero hours for someone who normally works is flagged because it often means a missing timesheet and sometimes a quiet termination. More than 16 hours in a day is flagged because it is almost always a punch error, though occasionally it is real. Seven consecutive days worked is flagged because it matters for fatigue and, in some states, for premium pay. In each case the skill raises a flag for the owner to answer and leaves the hours unchanged.